**Q: I'm new to the Claude for Financial Advisors plugin. When I run a portfolio rebalance review, what ends up in the file?**

A: Anthropic's portfolio-rebalance-review skill writes a markdown file with an Executive Summary and a drift analysis table. The other parts appear only if their steps ran:

- Risk & Scenario Analysis, and Further reads (Step 2b, the analytics step)
- The draft rebalance plan with tax impact summary, followed directly by the before/after allocation comparison (Step 4)
- A model mapping table (Step 3)
- The rebalance rationale memo, built from `templates/rebalance-rationale-memo.md` (Step 5)

Since the file carries client portfolio and account data, the skill says it should hold what this review needs and nothing more.